**I heard the differentiation skill has Claude attach the teacher plan last on purpose. Is that true, and why would it go last?**

It's true. On its Word path, the k12-lesson-differentiation skill in the anthropics/k12-teacher-skills repository tells Claude to present all four Word documents to the teacher together: `teacher_plan.docx`, `worksheet_group_a.docx`, `worksheet_group_b.docx` and `worksheet_group_c.docx`. The teacher plan is attached last so that it lands on top. The skill's stated reason is that chat surfaces stack attachments newest-first, which puts the last file attached at the top of the stack the teacher sees.